**What stays tied to your organization after using a bucket for EFS**

Use by a single workspace is enough to change how you should regard an Amazon S3 bucket supplied as customer-owned storage for Enterprise Frontier Safeguards (EFS, in beta on Claude Platform). From then on, consider certain parts of the setup bound to the organization whose workspace used it. Keep this in mind when planning to stop using the bucket. The parts in question are its IAM roles, its KMS key and the name of the bucket.